The Models API on Claude Platform lets developers query a model's limits and capabilities programmatically, and this applies to Claude Opus 5 (`claude-opus-5`). Code that needs to know what Claude Opus 5 supports, or which limits apply to it, can request that information from the Models API instead of depending on values copied in by hand.